**Worked example: department roles on a dual-seat Claude Enterprise plan**

An Owner at a company on a dual-seat Claude Enterprise plan, which has both Chat seats and Chat + Claude Code seats, wants each department to get its own feature set through role-based permissions.

She begins with the audit, the first setup step. Organization settings > Capabilities shows her which features are currently enabled or disabled for the organization. Organization settings > Members gives her the member list, which she can review or export, and she records whether each person's built-in role is User, Admin, or Owner.

Next she drafts department-based custom roles, one for each department:

- **Engineering:** chat, Cowork, Claude Code, and code execution
- **Research:** chat, web search, memory, and projects
- **Business:** chat, web search, and projects only

Each department needs a group to assign to its role. Engineering and Research already exist as groups in Okta, the company's identity provider, so she confirms that SCIM directory sync is configured and plans to sync them. Okta has no Business group, so she will create that one manually in Claude. Synced and manual groups can be used at the same time.

Comparing the draft with seat assignments turns up a problem. Two engineers sit on Chat-only seats. The Engineering role grants Claude Code, but a custom role doesn't override a seat-level restriction, so those two would still be unable to use Claude Code. She flags their seat assignments for a decision before migration.

She also checks the reverse case. If she had left chat out of the Engineering role, engineers on Chat + Claude Code seats would have no chat access, because a member whose custom role lacks the chat capability can't chat on any seat type. All three of her roles include chat.